The policy-monitor skill, part of the privacy-legal plugin in Anthropic's claude-for-legal GitHub repository, checks whether a company's published privacy commitments still match its practice, and its sweep covers sector-specific notices as well as the website policy. When the `## Regulatory footprint` section of the plugin's config lists a sectoral regime such as GLBA, HIPAA, FERPA or COPPA, the sweep compares practice against that regime's notice in addition to the website privacy policy. If no such notice has been configured, the sweep flags that it is missing.